**Q: First time calling this from a terminal. I have an Anthropic API key and a memory store ID. Can someone show me a complete curl command?**

Set `MEMORY_STORE_ID` to your store's ID (it looks like `memstore_...`) and `ANTHROPIC_API_KEY` to your key, then run:

```bash
curl https://api.anthropic.com/v1/memory_stores/$MEMORY_STORE_ID \
    -H 'anthropic-version: 2026-10-21' \
    -H 'anthropic-beta: agent-memory-2026-07-22' \
    -H "Authorization: Bearer $ANTHROPIC_API_KEY"
```

This calls the Claude API's beta Retrieve a Memory Store endpoint, a GET request whose path ends in the store ID. The API key travels as a bearer token in the `Authorization` header, while the other two headers set the API version and the `agent-memory-2026-07-22` beta. A 200 response contains a `BetaManagedAgentsMemoryStore` object describing the store, which is a named, workspace-scoped container for agent memories in Claude Managed Agents.